**What a Claude API usage tier contains**

Each usage tier of the Claude API carries two kinds of limits: spend limits and rate limits. Both differ from tier to tier. The rate limits are currently measured in requests per minute (RPM), input tokens per minute (ITPM) and output tokens per minute (OTPM). An organization's tier therefore governs its spending limit as well as the rate at which it can use the API.